**`thinking.display` set to `"summarized"`**

`display`, given the value `"summarized"` inside the `thinking` object, opts a Claude API request in to receiving thinking text. On Fable 5/5.1/5.2, Mythos 5/5.1/5.2, Opus 4.7+ and Sonnet 5+, the default display is omitted, so a request without this key gets empty thinking text.

```typescript
thinking: { type: "adaptive", display: "summarized" },
```

Claude Opus 5.6 falls in the Opus 4.7+ range, so it needs the opt-in before `block.thinking` has anything to print.